During review of a newsroom fact-sheet generator, someone spots that the code for connecting publishers' Claude organizations loads its sign-in JWT once at startup and keeps it in memory for every later call to `auth.claude.com`.

Those calls belong to Linked billing, in beta on the Claude API, where a customer approves an OAuth app and is then billed for requests. Requests to `auth.claude.com` authenticate with a client assertion. This is a JWT issued by the developer's identity provider for the app's **Expected audience**. Anthropic's samples take it from the file that `CLIENT_ASSERTION_FILE` names, or have it pasted in place of `YOUR_CLIENT_ASSERTION_JWT`. The samples that use the file read it for each request, because the JWT in it rotates. The fix is to move the file read out of startup and into the function that sends each request.